**What each number in a Claude `[x1, y1, x2, y2]` box means**

`[x1, y1, x2, y2]` describes a rectangle by two corners: `(x1, y1)` is the top-left and `(x2, y2)` is the bottom-right. A prompt to Claude can spell this out: "Return the bounding box of each table as `[x1, y1, x2, y2]` (top-left and bottom-right corners) in pixel coordinates." Counting starts from `(0, 0)` at the top-left corner of the image Claude processes. Larger x values lie further right, and larger y values lie further down.